**Why does some of our usage have no project at all? I thought everything belonged to one.**

Not all usage has a project at the moment it occurs. In the beta reports by project of Claude Platform's Usage and Cost Analytics API (header `analytics-usage-cost-2026-08-24`), usage that is assigned to a project when it occurs stays in that project. Two kinds of usage can start out unassigned:

1. Usage in some sessions, such as a Cowork session started on claude.ai or a chat in Chat and Cowork unified, which brings Cowork's features into claude.ai chat.
2. Usage from before a session was added to a project.

Such usage remains in the rows with no project, unless it dates from before December 15, 2026 (UTC), when it can be listed under a project in some cases.